**Where output and cross-matter decisions are made in ip-legal**

Choosing where to write a result, and what goes in it, belongs to the substantive skill doing the legal work in the ip-legal plugin (Anthropic's claude-for-legal repository). Whether files may be read across client matters is governed by the `Cross-matter context:` flag in the practice-level CLAUDE.md. The file-management layer between them only reports which matter folder is active and follows the flag without judging whether cross-matter access is appropriate. That layer is the matter-workspace skill.